When the per-user rows for a Claude Enterprise organization show no Code Review spending or Claude Tag (Claude in Slack) activity in Slack channels, the cause is attribution: that cost has no user account, and the legacy `GET /v1/organizations/analytics/user_cost_report` reports only cost tied to one. The complete picture, including unattributed cost and organized by product, comes from a different endpoint, `GET /v1/organizations/analytics/cost_report`, requested with the parameter `group_by[]=product`.